**OpenTelemetry tracing in the Anthropic PHP SDK**

Native OpenTelemetry tracing was added to the Anthropic PHP SDK client in version 0.58.0 (2026-10-14). When an app registers a global tracer provider, the upgraded SDK creates spans with that provider, and those spans are exported along with the app's other traces. Requests also receive trace context headers from the global propagator. Tracing can be disabled by passing `openTelemetry: false` to the client or through an environment variable:

```sh
export ANTHROPIC_OPEN_TELEMETRY=false
```